**Q: I thought anyone who came into Claude Enterprise through JIT or SCIM was locked to the seat they got automatically. Can I really not change it by hand?**

You can change it. JIT and SCIM provisioning give a new user an Enterprise seat automatically when one is available, but that assignment isn't final. Afterward, Admins and above can manually adjust the member's status in Organization settings > Members.

Removing the seat assignment is one example. Find the member, open the dropdown under **Tier**, and select "No seat assigned," which keeps the person in the organization without access to Claude. To confirm you have the needed role, click your name or initials in the lower left corner, where the role appears beside your organization's plan type.